A game studio submits item descriptions to Claude for bulk translation. Its Go build tool waits a fixed hour and then tries to collect the output, with no idea whether the work has finished or how much remains.

Asking is better than guessing. Batches in the Claude Message Batches API run asynchronously and can take up to 24 hours, so the tool should poll, meaning it fetches the batch repeatedly until processing ends. With the Anthropic Go SDK:

```go
for {
    batch, err = client.Messages.Batches.Get(ctx, batch.ID, anthropic.MessageBatchGetParams{})
    if err != nil {
        log.Fatal(err)
    }
    if batch.ProcessingStatus == anthropic.MessageBatchProcessingStatusEnded {
        break
    }
    fmt.Println("processing:", batch.RequestCounts.Processing)
    time.Sleep(60 * time.Second)
}
```

The loop exits when `ProcessingStatus` equals `anthropic.MessageBatchProcessingStatusEnded`. Until then, `batch.RequestCounts.Processing` gives the number of requests still being processed, which suits a build log. This example pauses 60 seconds between calls.